**When the history ends on Claude's response after cleanup**

Imagine the last `user` message held nothing but a late result for an async tool call. Taking that result out empties the message, so the message is dropped, and now Claude's response is the final entry in `messages`. Append a new `user` message after that response before sending to the Claude Messages API. This sequence of removing late results, discarding emptied messages and closing with a `user` turn where needed is part of turning async calls into ordinary calls.